With an organization's IP allowlist being enforced, the Claude API turns away requests in two situations: the request's address falls outside the allowlist, or the address is unknown. Both produce a 403 status. The error code documented in the beta reference for these refusals is `ip_not_in_allowed_range`, which comes with a `BetaIPNotInAllowedRangeErrorDetails` details object.